**Q: How do I edit a Claude Tag Bundle credential that already exists? Do I have to delete it and create a new one?**

No, you can change it in place. The Claude API's beta Update Bundle Credential endpoint is `POST /v1/organizations/claude_tag/bundles/{bundle_id}/credentials/{credential_id}`, and the credential keeps its identifier after the change. The `bundle_id` is the Bundle's identifier and starts with `capp_`. The `credential_id` starts with `apc_`. This request renames a credential:

```bash
curl https://api.anthropic.com/v1/organizations/claude_tag/bundles/$BUNDLE_ID/credentials/$CREDENTIAL_ID \
    -H 'Content-Type: application/json' \
    -H 'anthropic-version: 2026-10-21' \
    -H 'anthropic-beta: experimental-claude-tag-2026-10-21' \
    -H "Authorization: Bearer $ANTHROPIC_API_KEY" \
    -d '{
          "display_name": "Internal billing API"
        }'
```

Credentials whose `read_only` field is true are the exception. Those are changed in claude.ai.